Midway through a hackathon, one volunteer arrives late with no team, and another discovers she was put with the wrong group. The teams are already meeting, and Farah, who wrote the event's Windows tool, must place both of them without restarting anything.

For breakout rooms that are already running, the Zoom Windows Meeting SDK gives the job to the Admin role, `IBOAdmin`. The Creator role's `AssignUserToBO` is for preassignment before rooms start, so it is the wrong call here. The Zoom plugin's example shows two Admin methods. `AssignNewUserToRunningBO` puts a new user into a running room, which suits the latecomer. `SwitchAssignedUserToRunningBO` moves a user who is already assigned, which suits the misplaced volunteer.

```cpp
bool success = admin->AssignNewUserToRunningBO(userId, roomId);
success = admin->SwitchAssignedUserToRunningBO(userId, newRoomId);
```

Each call takes a user ID and a room ID and returns a bool.